"One settings screen for every model" was the plan for a legal-citation formatter that offers Claude Opus 4.5 and Claude Haiku 4.5. The screen has a reasoning-size field and a control for how hard the model works. The question is which controls to show for which model.

Neither model supports adaptive thinking on Claude Platform, so both think through extended thinking: thinking type `"enabled"` plus `budget_tokens`. The setting is deprecated, but it is meant for models like these where adaptive thinking isn't available.

They differ on effort. Claude Opus 4.5 supports effort together with the thinking budget, so it gets both controls. Claude Haiku 4.5 has extended thinking only, with no effort support, so its screen shows just the budget field and its requests leave effort out.